**Can file downloads overlap with the agent's first tool calls?**

*To save startup time, I'd like to launch the worker right away and let my dataset copy into the self-hosted sandbox in the background. The agent will probably take a moment to need it anyway. Fine?*

Finish the copy first. For a self-hosted sandbox in Claude Managed Agents (beta), session-specific files need to be staged in the working directory before any tool runs, and a background download doesn't ensure that ordering.

Arrange your spawn script, the script that launches a sandbox for each claimed session, so the steps are sequential. It retrieves the session, reads the file references from `metadata`, completes staging into the working directory, and only then lets tools start. Anthropic doesn't mount files into self-hosted sandboxes, so this timing is your code's job.